Setting up to build a quote-generating support chatbot with Claude involves three checks. Python must be version 3.10 or later. A Claude API key must be available in the environment variable `ANTHROPIC_API_KEY`. The dependencies must be installed:

```bash
pip install anthropic streamlit python-dotenv
```

Those are the prerequisites of Anthropic's customer support agent guide, whose chatbot also answers product questions and keeps to its topic, and which relies on tool use for the quotes.